**New to this: the backup is finished and I have two extracted folders. What do I run, and where, to move self-hosted Claude Managed Agents onto the new Docker Compose stack?**

Begin in the old Compose directory. In both commands, `<new-directory>` is the full path of the `compose` directory inside the new archive.

```bash
ls "<new-directory>/.env" && docker compose down
```

That confirms the new `.env` exists and then stops the old stack. Never add `-v` to `docker compose down`, because that option deletes your database.

Next, build and start the new stack:

```bash
cd "<new-directory>" && docker compose up --build -d
```

This second command waits until your server is healthy. During startup, the new release migrates the database before the server comes up.